**`create_outcome_unknown`: a `503` among the credential errors**

Unlike most Claude Tag API credential errors, `create_outcome_unknown` carries status `503`. Its message reads:

```text
the credential may or may not have been stored; send the request again, which adds no duplicate
```

The API was unable to confirm that the new credential was added to the Bundle, so either outcome is possible. Resending the request is the fix, and it won't leave the Bundle with a second copy. The Claude Tag API is a beta limited to Claude Enterprise organizations.